**How-to: the NRI pattern for a terminology review system on Claude**

Nomura Research Institute (NRI), a Japanese consulting and IT solutions firm, built a specialized terminology review system for Japanese business documentation on Claude in Amazon Bedrock. The steps below restate its method as described in Anthropic's case study.

1. **Test candidate models on real work.** NRI compares multiple AI models for a given task. Its tests are custom-built from real Japanese business operations and take the place of standard industry benchmarks. Claude 3.5 Sonnet came out on top in those internal benchmarks.
2. **Look at instruction following and language comprehension.** Yuki Kitamura, promotion leader in NRI's AI Center of Excellence (AI-CoE), said the surprise was how Claude could understand and follow complex instructions where other AI models had more trouble; the remark names no model version. The case study adds that Claude's grasp of Japanese language nuances made it the optimal choice for this system.
3. **Put the document and a checklist in the prompt.** NRI's prompts combine a complex Japanese document containing specialized terminology, a financial document for instance, with checklists. The system then identifies issues and suggests corrections.
4. **Reuse earlier reviews.** Past review examples go into a database and serve as few-shot examples, which are sample cases included in the prompt to demonstrate the task.
5. **Filter typical errors.** The system screens out common AI mistakes, such as proposing changes that are not substantive.

Anthropic's case study states that NRI's system matches human reviewer accuracy in identifying document issues.